**Q: My impression is that Code w/ Claude SF 2026 was just prompting tips on slides. Is that fair?**

No, the program was broader in both subject and format. Anthropic's May 12, 2026 recap of Code w/ Claude SF 2026, the San Francisco edition of its annual developer conference, listed prompting as one topic among several. Sessions ranged from prompting and model selection to architecting skills and scaling AI-native engineering teams. As for format, Anthropic said it demonstrated these ideas through live coding sessions, customer deep-dives, and hands-on tutorials. So the material went from individual technique up to the level of engineering teams, and some of it was hands-on.